**Troubleshooting: Claude Code refuses, ignores, or warns about `bypassPermissions`**

`bypassPermissions` is the Claude Code permission mode that disables most permission prompts and safety checks. Use it only in isolated environments such as containers, VMs, or dev containers without internet access. Three symptoms can appear when you request it.

**Symptom 1: an error at launch**

```text
Error: bypassPermissions not supported in restricted mode
```

Cause: the session was started with `--restricted`, a flag that requires Claude Code v2.1.248 or later, and Claude Code refuses `bypassPermissions` in such a session.

Fix: decide which of the two you need. To stay restricted, remove the flag or setting that enables bypass, such as `--dangerously-skip-permissions`. To keep `bypassPermissions`, start without `--restricted` or `CLAUDE_CODE_RESTRICTED`.

**Symptom 2: a notice in a background session**

```text
Bypass permissions was requested at launch and ignored · if that was you, ~/.claude/settings.json needs "skipDangerousModePermissionPrompt": true
```

Cause: the bypass permissions warning is a dialog that asks you to accept responsibility for actions taken without permission checks. The background session looked for your acceptance in user or managed settings, found none, and ignored the bypass request made at launch.

Fix: add `"skipDangerousModePermissionPrompt": true` to `~/.claude/settings.json`, then start a new background session.

**Symptom 3: `claude agents` shows the warning, but interactive sessions skip it**

Likely cause: `skipDangerousModePermissionPrompt` is set in `.claude/settings.local.json` or in a `--settings` file. Interactive sessions treat the key in those places as your acceptance, and `claude agents` does not.

Fix: accept the warning, whether or not you find the key in one of those files. Accepting adds the key to `~/.claude/settings.json`, which is where `claude agents` looks for it.